Headquarters relocated over the weekend, and Anneke, the IT administrator at a publishing house, has been asked to make sure that the next Claude invoice shows the new location. Her company is on a sales-assisted Team plan, and she has started drafting an email asking someone to change it for her.

The email isn't necessary. On sales-assisted Claude Team plans and on Enterprise plans, the billing address can be updated directly in Settings > Billing > Billing Addresses. Changes take effect immediately for future invoices, so invoices issued after her edit use the new address.

Anneke should enter the primary place of business receiving the product, since the billing address determines how taxes are calculated. Self-serve Team plans work differently: there the address matches the payment method and is changed by clicking "Update" next to the payment method in Settings > Billing.